To rehearse a launch, the developer of a kayak-tour booking site registered two OAuth apps, one for staging and one for production. She then copied her testers' accounts across. When the testers logged in to production with their Claude accounts, none matched an existing row.

This is expected when signing in with Claude, a Beta Service on Claude Platform. The ID token's `sub` claim identifies a person's Claude account, and it is pairwise. Within one OAuth app it stays stable, so it works as that app's user key. Every other app receives a different `sub` for the same account, and that includes other apps with the same owner.

A `sub` collected by the staging app therefore never matches one issued to the production app. She should store each `sub` as belonging to the app that received it and look it up only there.